**Our login service runs on a different domain from our MCP server. Is there anything special to check so Claude finds it when people connect?**

Three things need checking whenever a Claude MCP connector's authorization server and MCP server are on different hosts. First, the protected resource metadata, served at `/.well-known/oauth-protected-resource`, must have its `authorization_servers` field pointing at the authorization server. Second, the authorization server's host has to be reachable from Anthropic's egress range, so opening up only the MCP server host isn't enough. Third, that host must answer either `/.well-known/openid-configuration` or `/.well-known/oauth-authorization-server`.

Anthropic's connector diagnostic checklist calls this step the cross-host hint. It comes right after the discovery metadata check and applies only to split-host setups like yours.